Halfway through a game of a text adventure, the player finds a locked chest, and the studio's engine invents a lock-picking action on the spot. Nobody could have listed that action when the story began, so the developer needs a way to give Claude a tool that didn't exist on turn one.

The Messages API on Claude Platform handles this with tools defined in a message, a beta feature. With the `inline-tools-2026-09-15` beta header, append a `role: "system"` message holding a `tool_addition` block that carries the tool's whole definition (by value) instead of pointing to a name in `tools` (by reference). The same mechanism serves a tool whose schema changes later. It works on models that support mid-conversation system messages, such as `claude-opus-5-6`, on the Claude API, Claude Platform on AWS, Claude Models on Google Cloud (Anthropic managed) and Microsoft Foundry.

```json
{
  "role": "system",
  "content": [{
    "type": "tool_addition",
    "tool": {
      "type": "tool_definition",
      "definition": {
        "name": "pick_lock",
        "description": "Attempt to pick a lock in the current room.",
        "input_schema": {
          "type": "object",
          "properties": { "target": { "type": "string" } },
          "required": ["target"]
        }
      }
    }
  }]
}
```